A designer reviewing a staging site wants to see how the layout actually looks in the browser that an agent is driving. A text description of the elements would not show her the spacing or colours.

The browser toolset in the Claude Platform's beta Messages API provides a `screenshot` tool for this, with the input type `BetaBrowserScreenshotInput`. It captures the current browser viewport. Its one parameter, `tab_id`, is optional and names the tab to act on; when it is omitted, the tool uses the active tab. Because she wants the tab that is already active, the call needs no arguments:

```json
{
  "type": "tool_use",
  "id": "call_02",
  "name": "screenshot",
  "toolset_name": "browser",
  "input": {}
}
```